**Timeline: certified queries and live sharing in Claude Data**

Anthropic's Claude changelog describes three points in the rollout of certified queries and live sharing, two features of Claude Data.

**The beta.** Both features were in beta first. Organizations could turn on live sharing, the feature that shows a shared dashboard's viewers results from the sharer's connections, and those that did so keep it on.

**General availability.** The changelog entry, titled "Claude Data certified queries and live sharing now generally available", states that the two features "are now out of beta." It explains certification this way: "Your data team can certify the official queries it has approved, so new dashboards can reuse them, and any chart built on a certified query carries a badge." A person who looks at a chart can therefore use the badge as the sign that a certified query lies behind it.

**January 6, 2027.** On this date, certified queries turn on by default for most Enterprise organizations. The date is given for certified queries only and is not tied to live sharing.

**At any time.** The admin control for Claude Data is not attached to a date. Admins can turn Claude Data on or off whenever they choose in Organization settings > Artifacts. Live sharing has a separate on or off setting in that same location.